**Q: I've practiced advertising law for years and hate memos that list every guideline. My understanding is that marketing-claims-review leaves out the Endorsement Guides when the copy has no testimonial. Correct?**

Correct, provided the copy also has no endorsement or influencer content. The marketing-claims-review skill in Anthropic's claude-for-legal product-legal plugin tells Claude to cite the Endorsement Guides (16 CFR Part 255) only when the copy contains an endorsement, testimonial or influencer content. Likewise, disclosure-overlay rules appear only if a claim in the asset triggers them, and a sector regulator only if the copy targets or implicates that sector. A standard stays in the output only by mapping to a specific quoted claim. The skill's reasoning is that a blanket list of every FTC guideline, NAD practice note or sector rule makes the load-bearing ones invisible.